A research software engineer maintains a simulation package whose modules call one another in tangled ways. She worries that having Claude work on it will use up a great many tokens, the units of text a model processes, and that the links between modules will be hard to follow.

Serena, a semantic code analysis MCP server in the Claude plugin marketplace, speaks to both concerns in its listing. The listing describes its codebase interaction as token-efficient, and says its tools work at the symbol level so that large codebases can be navigated without reading entire files. It also states that the toolkit exploits the relational structure of code to help Claude work effectively on complex projects. One example is `find_referencing_symbols`, a tool for locating references to a symbol such as a class or function.